**Timeline: one order through `restock`, from request to bill**

This sequence follows an order through `restock`, a skill in Anthropic's Small Business plugin that chains `inventory-planner` (what to buy) and `ap-processor` (what it will cost).

1. **The request.** The owner says "we keep running out of filters." Other phrases the skill is meant for are "what do I need to reorder," "am I going to run out," "restock," "draft a PO for my supplier," and "how much cash is sitting in the warehouse."
2. **The buy list.** The owner approves what to order.
3. **The drafts.** For the approved lines, `inventory-planner` writes a purchase order (PO) for each vendor and an accompanying email in the owner's voice.
4. **The send decision.** The vendor, line items and total are stated, and both drafts wait for an explicit yes. The earlier approval does not carry over, because agreeing on what to order differs from committing the money and spending the vendor relationship.
5. **The records.** `inventory-planner` keeps the approved PO, with vendor, line items, quantities, prices and expected date. `ap-processor` is given the vendor, PO number, total and expected date, plus the account, class and job that the spend belongs to.
6. **The coding approval.** The ledger stays untouched until the owner says yes. An uncertain code on a new vendor prompts a question from `ap-processor` instead of a guess. The result is a coded memo filed against the vendor, never a bill or a payment.
7. **The bill.** When it lands, its price and quantity can be checked against what was approved.
8. **Payment.** This falls outside `restock`, in which no money moves. It is handled by `/pay-the-bills`.